**Explicit values of `preferredNotifChannel`**

`preferredNotifChannel`, which decides how Claude Code notifies the user about finished tasks and waiting permission prompts, accepts five values beyond `"auto"` and `"terminal_bell"`. `"iterm2"` sends an iTerm2 desktop notification, and `"iterm2_with_bell"` sends that notification and rings the bell. `"kitty"` sends a Kitty desktop notification, `"ghostty"` sends a Ghostty desktop notification, and `"notifications_disabled"` sends no notification.

```json
{
  "preferredNotifChannel": "iterm2_with_bell"
}
```